A freelancer's invoicing server lets Claude create invoices. A client asks for one to be created and then amended, and the second step stalls, because the create tool replied with nothing but "ok". Her listing tool, meanwhile, passes along the upstream API's entire response, and another tool returns a scraped web page.

All three appear on the "don't" list in the tool-design reference of the `build-mcp-server` skill, part of the `mcp-server-dev` plugin in anthropics/claude-plugins-official. MCP tools should not return raw HTML. They should not return megabytes of unfiltered API response. They should not return a bare success with no identifier either, since "ok" after a create leaves Claude unable to reference what it made.

She follows the reference's alternatives: a short confirmation with an identifier, in the style of "Created issue #123", JSON for structured data, and truncated results that say they were truncated.